You posted one answer to a subagent's tool call, but a log that merges the session-level stream (the primary thread) with the subagent's thread shows two entries. Claude Managed Agents (beta) can surface the response on both threads, and the two `id` values needn't agree, so `id` can't be used to pair them. Pair them on `type` along with `custom_tool_use_id` for a custom tool result, or along with `tool_use_id` (C# and Go `ToolUseID`, PHP `toolUseID`, Java `toolUseId`) for a confirmation.